The self-hosted Agent Proxy for Claude Code is separate from your corporate egress proxy. It's a proxy you run in your network to add saved credentials to sessions' requests; it's in public beta and needs Claude Tag. A runner, the program that executes cloud sessions on your hosts, connects to the Agent Proxy directly, as do its sessions, and both ignore `HTTPS_PROXY` for it. Self-hosted environments are in public beta on Team and Enterprise plans and are off by default.